A third-year clinic student has three small notes to send before Friday. One confirms an appointment, one asks a client to bring in pay stubs, and one says that a motion has been filed. A fourth client wants to know whether she should accept a settlement.

The first three fit `client-letter`, a skill in the Legal Clinic plugin for Claude. It produces routine client correspondence from templates, such as appointment confirmations, document requests and brief "we filed it" updates. The letters use plain language and include required elements, and the skill provides supervision routing.

The fourth request falls outside the skill. The plugin's listing marks `client-letter` as "NOT substantive advice," and a recommendation about accepting a settlement is advice. The student should use `client-letter` for the three routine notes only.